After upgrading dependencies, Aisha finds that her internal agent service fails immediately on one configuration, before Claude does any work. The same settings raised no complaint on the older package.

The cause is a validation step in the Claude Agent SDK. The `skills` option on `query()` can hold a list of names of Agent Skills (the `SKILL.md` packages Claude may invoke). When an entry can't work as an exact skill name, `query()` rejects the list before it starts the Claude Code process. The TypeScript SDK throws an `Error` and the Python SDK raises `ValueError`, each stating the rule the entry broke.

The timing fits her upgrade: TypeScript Agent SDK versions before 0.3.221 and Python Agent SDK versions before 0.2.129 didn't run this check. Aisha should read the message and replace the offending entry with the skill's exact name.